**Q: I inherited a repo with Claude Sonnet 3.5, 3.7, 4 and 4.5 scattered through it. Surely 4.5 is recent enough to keep, so which of the others have to go?**

On the Claude API, all four need replacing. Claude Sonnet 4 (also written 4.0), Sonnet 3.7 and Sonnet 3.5 are retired. Claude Sonnet 4.5 is retired too on Anthropic-operated platforms, as of Nov 30, 2026, although Amazon Bedrock's `bedrock-runtime` still serves it. The suggested replacement is the same in every case: Claude Sonnet 5.6, model ID `claude-sonnet-5-6`. Amazon Bedrock and Claude Models on Google Cloud (Google managed) set their own retirement schedules, so check those separately if the repo calls them.